Coming from relational databases, a new hire on a data team wants to see every column of an account record and reaches for an asterisk out of habit. SOQL, the Salesforce query language, has no `SELECT *`, according to the Salesforce REST API reference in Anthropic's claude-tag-plugins repository. Three expressions expand to groups of fields instead: `FIELDS(ALL)`, `FIELDS(CUSTOM)` and `FIELDS(STANDARD)`. `FIELDS(ALL)` and `FIELDS(CUSTOM)` require the result set to be bounded to 200 rows or fewer, either with `LIMIT 200` or with an `Id IN (...)` list. `FIELDS(STANDARD)` has no such cap. The reference marks these expansions as for exploration only, which fits her goal of looking around an unfamiliar object.

```
SELECT FIELDS(ALL) FROM Account LIMIT 200
```